**`KeyError: 'tool_type'` in my Python hook server**

*I checked for `None`, but the key isn't there at all. Bug on Anthropic's end?*

That's intended. In an Inference hooks tool call frame (Claude Enterprise organizations only), the `tool_info` object guarantees just one field, `type`. Anything inapplicable or unknown is dropped from the object and is never sent as `null`, which makes `{"type": "client"}` a full, valid value. Use `.get()` for the rest:

```python
info = block["tool_info"]
kind = info["type"]
tool_type = info.get("tool_type")
origin = info.get("origin")
```

Handle `kind` loosely too. New values might be introduced, and your server should respond to one it doesn't recognize with an allow or deny verdict, not an error. Don't count on any other field accompanying such a value.